One parser can handle much of both Claude Rate Limits API listings, since the organization and workspace endpoints each return `data` plus `next_page`, with `group`, `models` and `limits` on every entry. It must branch on the identifiers. Entries for a workspace name that workspace in `workspace_id` and carry a `rate_limit_id`, whereas entries for the organization carry `id`. The entry's `type` says which shape is at hand:

```json
{ "id": "rlt_01NwFawrTvAijwqn8AjKVBPS", "type": "rate_limit" }
```

```json
{
  "workspace_id": "wrkspc_01JwQvzr7rXLA5AGx3HKfFUJ",
  "rate_limit_id": "rlt_01NwFawrTvAijwqn8AjKVBPS",
  "type": "workspace_rate_limit"
}
```

Both snippets omit the shared fields.